Reading the output of a message batch through the beta namespace of Anthropic's TypeScript SDK means a GET to /v1/messages/batches/{message_batch_id}/results, made by `client.beta.messages.batches.results`. Removing a batch is a DELETE to /v1/messages/batches/{message_batch_id}, made by `delete` on the same object. Enumerating batches is a GET to /v1/messages/batches, which the `list` method performs. The comments below give each return type.

```ts
client.beta.messages.batches.results(messageBatchID, { ...params })
// -> BetaMessageBatchIndividualResponse
client.beta.messages.batches.delete(messageBatchID, { ...params })
// -> BetaDeletedMessageBatch
client.beta.messages.batches.list({ ...params })
// -> BetaMessageBatchesPage
```